# Briefing: The Final Deliverable of the initiating-coverage Skill

**Subject.** The equity research initiation report produced by Task 5 (Report Assembly) of the initiating-coverage skill, found in the equity-research plugin of Anthropic's anthropics/financial-services repository.

**What arrives.** Task 5 delivers exactly one file, `[Company]_Initiation_Report_[Date].docx`. The skill forbids executive summaries, "highlights" documents and any other extra files alongside it.

**Size and format.** The report is a professional DOCX with clickable hyperlinks, built to these specifications:

| Measure | Range | Stated minimum |
|---|---|---|
| Pages | 30-50 | 30 |
| Words | 10,000-15,000 | 10,000 |
| Embedded charts | 25-35 | 25 |
| Tables | 12-20 | 12 |

**Page plan.** The skill assigns the pages as follows:

| Pages | Content |
|---|---|
| 1 | Investment Summary (INITIATING COVERAGE format) |
| 2-5 | Investment thesis and risks |
| 6-17 | Company 101 |
| 18-30 | Financial analysis and projections |
| 31-40 | Valuation analysis |
| 41-50 | Appendices |

**Final checks.** A closing verification confirms that the page, word, chart and table counts fall within the ranges above. It also confirms two points of accuracy: all citations are clickable hyperlinks, and the numbers match the financial model exactly. That model is the Excel workbook built in Task 2 of the same workflow.

**Status of the output.** The repository's README states that nothing in it constitutes investment, legal, tax, or accounting advice. Its agents draft analyst work product for review by a qualified professional, and every output is staged for human sign-off.